**A desktop agent that supports only some actions**

Five working actions can be enough for a first desktop agent: take a screenshot, read the cursor position, click, type, and press keys. The other 12 of the 17 computer use tools need no stub code, since an unimplemented tool goes to the Claude API marked as disabled. You get this behavior by writing a driver, meaning a subclass with a method for each tool you do support. The parent class, in beta in both the Python SDK and the TypeScript SDK, is `BetaAbstractComputerToolset20260801`.